A weather enthusiast's local MCP server needs each user's API key. He wants the key hidden as it is entered and stored safely, so his first instinct is to mark the field `secret`.

That property does not exist in the v0.4 manifest schema for MCPB, the format that bundles a local server with its runtime. The correct property is `sensitive`. Setting `"sensitive": true` on a `user_config` field, which defines an install-time setting, stores the value in the OS keychain and masks it in the UI.

```json
"user_config": {
  "apiKey": {
    "type": "string",
    "title": "API Key",
    "description": "Your service API key. Stored encrypted.",
    "sensitive": true,
    "required": true
  }
}
```

Adding `"required": true` also blocks the install until a key is entered.